Chart 3 must stay away from the old install of a Claude Enterprise MCP tunnel marked "This is a beta tunnel". Never change that install's chart, because Argo CD and `helm template` deployments have nothing that blocks chart 3 from replacing it. The new release goes into a separate install next to the old one. Name it `mcp-tunnel-3` in place of `mcp-tunnel` in each step and command, give its files their own directory, and follow the Helm or Docker Compose setup through the test tool call.